Putting a participant's video on a web page takes two steps in the Zoom Video SDK for Web: obtain an element for that user's video, then add it to the page with `container.appendChild(element)`. The partner-built Zoom plugin in Anthropic's knowledge-work-plugins repository shows both, using the `stream` object fetched once the session is joined:

```javascript
const element = await stream.attachVideo(user.userId, VideoQuality.Video_360P);
container.appendChild(element);
```

The first argument identifies the participant and the second, `VideoQuality.Video_360P`, sets the quality. The element comes from awaiting `stream.attachVideo`.